Beyond the token and registration URLs, an authorization server's document may list revocation, userinfo, and introspection endpoints. When that document is edited for OAuth through an MCP tunnel in Claude Enterprise, these don't all land on the same host. Revocation and userinfo are Claude's calls, so they take the route's tunnel hostname. Introspection and `jwks_uri` are used by the MCP server, so they remain on a hostname within that server's reach. This sorting by caller is part of the split metadata method.